**`GET /v1/organizations/analytics/usage`**

Get Token Usage By Dimension is an endpoint of the Claude platform's beta organization Analytics API. It returns token usage across a date range, broken out by dimension. A companion endpoint, Get Cost By Dimension at `/v1/organizations/analytics/cost`, reports cost in USD across a date range with the same kind of breakdown.

```
GET /v1/organizations/analytics/usage
```